**Worked example: following two sessions through a commerce-agents demo**

Consider one running vertical from the `examples/` directory of Anthropic's anthropics/commerce-agents repository. A customer uses the storefront, where the shopping agent works, and a staff member uses the merchant app, where the merchant agent works.

**The customer's session.** The storefront calls `POST /api/session` and names a profile from `data/users.json`. From then on, each request identifies itself only by the session id, sent in one header:

```
X-Session-Id: <session id>
```

The routes read the principal, meaning the identity the request acts for, from that id. The code involved lives in `demo_common/`, the host code shared by all four vertical APIs: `sessions.py` is the session store and `storefront.py` holds the storefront routes.

**The staff member's session.** A merchant session binds to the one merchant that the process serves, and its later requests likewise carry only `X-Session-Id`. The merchant router is `merchant.py`. The same folder also has the app and middleware in `host.py`, the memory routes and fixture seeder in `memory.py`, and mock-backend helpers in `*_fixtures.py`.

**A change awaiting approval.** Every merchant write is staged until a person approves it. Suppose the merchant agent stages a change and the staff member types an approval in chat. With `MERCHANT_REQUIRE_HOST_APPROVAL` at its default of `1`, that message does not apply the change, because the button on the preview card is required. Had the API started with the variable set to `0`, the typed approval could have applied it.

**Where this state is kept.** Both sessions, the customer's cart and the staged change are held in one process's memory in `demo_common`. For that reason the examples run a single worker.